# Code review: a security rule for a Claude Approvals organization policy

The proposed rule goes into the organization policy, the `.claude/approvals.yml` in the config repository. The team shares this file between github.com and a second GitHub host, `acme.ghe.com`.

```yaml
  - purpose: "A change to the review rules takes someone from security."
    paths: ["org:**/.claude/**", "org:**/REVIEW.md"]
    verdict: { claude: comments, seats: [{ count: 1, from: [acme/security, "!pr/authors"] }] }
```

**Comment 1: `nested` is missing.** Without it, the rule gets the default, `overwrite`. Any repository rule with a `verdict` that applies to these files then replaces this rule, even when the repository's rule is looser. Add `nested: inherit`, so that a pull request has to satisfy this rule as well as the repository's rules.

**Comment 2: the team name has no host.** Unprefixed names are for a policy file used on a single host. In a file shared across hosts, each login and team is listed once per host, with `github:` for github.com and the hostname for any other host. If someone later names a bot other than `bot:claude` or `bot:github-actions`, the host comes first, as in `github:bot:renovate`.

**Comment 3: a side effect to know about.** Excluding authors with `"!pr/authors"` brings a commit limit. Once the policy is enforced, a pull request with more than 250 commits shows the **Claude Approvals** check as **Action required**, titled **Too many commits to tell who wrote it**. An author clears it by squashing to 250 commits or fewer and force-pushing.

The revised rule:

```yaml
  - purpose: "A change to the review rules takes someone from security."
    paths: ["org:**/.claude/**", "org:**/REVIEW.md"]
    nested: inherit
    verdict: { claude: comments, seats: [{ count: 1, from: [github:acme/security, acme.ghe.com:corp/security, "!pr/authors"] }] }
```